**Worked example: how far Fiverr's MCP goes without signing in**

Consider a user who has no Fiverr account open and wants to hire help for a project. The user adds Fiverr's MCP to Claude from its listing in the Claude marketplace on claude.com, where it appears under the line "Find and hire freelancers". According to that listing, it helps with finding and hiring freelancers for any project from within the conversation.

The listing names these seven tools:

```
find_freelancers
get_seller_profile
get_seller_reviews_summary
list_seller_gigs
list_seller_reviews
take_brief_to_mira
talk_to_mira
```

The last two names refer to Mira, the AI headhunter that Fiverr provides.

**Step 1: browse and evaluate.** The user looks through freelancers and weighs them up. These activities are available to everyone, so the lack of a sign-in is no obstacle.

**Step 2: talk to Mira.** A conversation with Mira is also available to everyone, and the user can have one at this point.

**Step 3: submit a brief.** If the user decides to send a brief through Mira, signing in to a Fiverr account may be required. The listing words this as a possibility and attaches it to brief submission, while leaving the earlier steps open.

**Step 4: pay.** None of this step takes place inside the MCP. Project checkout and every payment are handled on fiverr.com, so the user completes the purchase on Fiverr's own site.